**Comparison: changes that leave Claude's preserved thinking intact, and where each stops being safe**

On the Claude API, a replayed `thinking` block stays usable when the current model can read it and the conversation before it is unchanged (the prefix check, run by models such as Claude Fable 5.1 and Claude Opus 5.5). Several common operations pass, and each has a boundary.

**A turn answered by a non-Claude model.** *Safe when* it is placed after the existing history as an ordinary assistant message with `text` and `tool_use` content. Earlier thinking remains valid, and so does Claude Fable 5.1 thinking minted afterward. *The guarantee ends when* the turn includes `thinking` blocks or anything earlier is modified.

**Reordering tools.** *Safe when* the same tools appear with the same definitions in a different sequence. *Unsafe when* a plain tool is added, removed or edited along the way.

**A deferred tool.** *Safe while* a tool marked `defer_loading: true` has not been referenced, because it sits outside the comparison. *The exemption ends* as soon as something references it.

**A new tool definition mid-conversation.** *Safe when* it arrives as an appended `tool_addition` carrying the definition, which requires the `inline-tools-2026-09-15` beta. *Unsafe when* it is inserted into the tool list as a plain tool.

**Moving up to Claude Opus 5.5.** *Safe when* the history is unchanged: in an observation on 2026-10-14, a Claude Sonnet 5.5 or Claude Haiku 5.5 block replayed to Claude Opus 5.5 returned `[]`. *Unsafe after an edit:* in the same observation, changing the first user message led to a `prefix_binding_mismatch` drop.